Transcripts from a theater box-office agent look different since its upgrade. Each assistant turn from Claude Opus 4.6 used to open with reasoning; now some begin directly with text, and the developer suspects the history is being corrupted.

The history is fine. The agent moved from extended thinking (`thinking.type` `"enabled"` with `budget_tokens`) to adaptive thinking (`"adaptive"`), and the two Claude API modes structure turns differently. Extended thinking has Claude think at the start of each assistant turn, and it requires the final assistant turn to begin with a thinking block. Adaptive thinking has Claude think when the request calls for it, and any block type may come first in the final assistant turn.

A seating puzzle for a large party might produce a thinking block while a question about showtimes might not. The developer should drop any check that demands thinking in first position.